**`"input_required"` in MCP 2026-07-28**

`"input_required"` is one of the `ResultType` values in version 2026-07-28 of the Model Context Protocol (MCP). `ResultType` tells a client what kind of result it has received. This value means that the request requires additional input. The result then contains an `InputRequiredResult` object, which gives the client instructions for providing that input before it retries the original request.